**`client.beta.sessions.threads.events.stream` (Python SDK)**

`client.beta.sessions.threads.events.stream` opens one thread's event stream in a Claude Managed Agents (beta) session. The thread ID comes first, `session_id` is a keyword argument, and `event_deltas=["agent.message"]` enables live previews. Fragments are read from `event.delta.content.text`. The authoritative text is in the buffered `agent.message`, in `event.content` blocks of type `text`.

```python
with client.beta.sessions.threads.events.stream(
    child_thread.id,
    session_id=session.id,
    event_deltas=["agent.message"],
) as stream:
    for event in stream:
        match event.type:
            case "event_delta":
                print(event.delta.content.text, end="")
            case "agent.message":
                print()
                for block in event.content:
                    if block.type == "text":
                        print(block.text, end="")
            case "session.thread_status_idle":
                break
```